An analytics add-on charges its Claude usage to each customer's Claude organization. A product manager proposes a free trial week during which the company absorbs the cost, and the developer starts on a switch that flips the payer.

One condition needs checking first. The add-on uses Linked billing, a beta feature on the Claude API, where a developer normally pays for a request by setting `bill_to` to `self` in the body's `billing_policy` field or by leaving `billing_policy` out. That option is unavailable if Anthropic has limited the developer's organization to billing customers. An organization under that limit can't pay for requests itself, so a company-paid trial week wouldn't be possible for it. If no such limit applies, the switch can work as planned.